**`effort`, `max_tokens`, caching and the model**

`effort`, `max_tokens`, caching and the choice of model are usually the biggest levers when a `/claude-api hillclimb` loop, which iterates on a Claude-powered app against a fixed eval, aims at lower cost or lower latency. Because they matter so much for those goals, the plan should state explicitly whether each is in scope or out of scope. A cost goal is saved in `_state.json`, the loop's state file, in this form:

```json
"goal": {"target": "cost_usd", "direction": "lower", "hold": ["accuracy"]}
```